**What does ENOSPC mean in this Claude Code warning, and how do I fix it?**

```text
Transcript writes are failing (disk full — ENOSPC) · recent messages may not be saved for resume
```

Claude Code saves the session transcript to disk as you work, and this warning means its writes to the transcript file are failing. The parentheses hold the cause and the underlying error code, here a full disk. Fix the condition that the code names:

- `ENOSPC`: free disk space.
- `EDQUOT`: raise or clear the disk quota.
- `EACCES`, `EPERM`, or `EROFS`: restore write access to the transcript location.

After the fix, the warning clears by itself at the next successful write, though messages sent while it was showing may still be missing when you resume.